An outdated image behind your sandboxes can cost sessions some features, or stop them from starting, once self-hosted Claude Managed Agents moves to a new release on Kubernetes. The risk applies to deployments that supply their own sandbox image. The prevention is a rebuild and push with each upgrade, preceded by a comparison of your own Dockerfile with the one in the new archive, `kubernetes/sandbox/Dockerfile`.